A developer who wants Claude Desktop, Claude Code or claude.ai to start and chat with agents already in a workspace needs the Managed Agents session primitives offered as callable tools. Anthropic's claude-quickstarts repository on GitHub (anthropics/claude-quickstarts) contains an MCP server that does exactly this. The project is titled "MCP server (TypeScript) × Claude Managed Agents", and its directory is `managed-agents/mcp-server-typescript`.